**Q: `key` is marked optional for GCP service-account credentials in Claude Tag updates. So I can change `scope` without it?**

No. On the Claude API's beta Update Bundle Credential endpoint, `key` is the JSON key file of a Google Cloud service account. For a `gcp_service_account_key` credential it becomes required when the update changes another field of `auth`, such as `scope` or `subject`, or when it lets the credential match requests that it did not match before, such as a new entry in `allowed_hosts`.

```json
{
  "auth": {
    "type": "gcp_service_account_key",
    "scope": "<scope-one> <scope-two>",
    "key": "<service account JSON key file>"
  }
}
```

The API never returns `key`, so you must supply it from your own copy.